Giving a Claude API agent a search tool during an eval also exposes any expected answers that are published on the open web. The same exposure can come from sandbox files, a repository checkout, old commits, or a grader prompt visible to the agent. Telling the agent not to look protects nothing, so the setup itself has to make those answers unavailable. The requirement is that ground truth not be reachable by the model under test.